A podcast show-notes tool written in Java runs on a laptop, a test server and production, each with a different Claude API key. Its developer wrote a small loader class that reads settings from outside the program and copies them into the client.

The Anthropic Java SDK already does that with `fromEnv()`:

```java
AnthropicClient client = AnthropicOkHttpClient.fromEnv();
```

The resulting client is configured from Java system properties or from environment variables. The system properties are `anthropic.apiKey`, `anthropic.authToken` and `anthropic.baseUrl`. Their environment counterparts are `ANTHROPIC_API_KEY`, `ANTHROPIC_AUTH_TOKEN` and `ANTHROPIC_BASE_URL`. When a property and its matching variable are both set, the system property takes precedence.

For the show-notes tool, each machine sets its own `ANTHROPIC_API_KEY` and the loader class can be deleted. A credential set outside the code belongs in its environment variable instead of a `-D` flag, because other users of the computer might be able to read the command line.